`CLAUDE_CODE_MAX_CONCURRENT_SUBAGENTS` changes how many subagents Claude can run at the same time in one Claude Code session. It takes a positive whole number. Without it, the default from Claude Code v2.1.349 depends on the machine's memory: 64 subagents when the machine has more than 4 GB, and 32 subagents when it has 4 GB or less.